**Steering how Claude reasons without micromanaging it**

*Building a physics tutor. I want better reasoning and a consistent approach to problems. What goes in the prompt?*

Two techniques help on current Claude models (Claude 4.6 and later, plus Claude Haiku 4.5). First, keep the instruction general. "Think thoroughly" often yields better reasoning than a hand-written sequence of steps, because Claude's own reasoning frequently goes beyond what a person would prescribe. Second, use multishot prompting, which means including several worked examples. These shape how Claude approaches similar problems in its thinking blocks. Give each one three parts:

```text
Problem: A cart travels 30 m in 6 s. Find its average speed.
Method: Divide distance by time.
Expected answer: 5 m/s
```